Planning notes for a florist's ordering assistant list two wishes: run the agent in Claude Managed Agents, and let it click through wholesalers' JavaScript-heavy ordering pages. The developer starts looking for the setting that combines them.

No such setting exists at present. Acting on webpages like these is the job of the browser use tool, and that tool is not available in Claude Managed Agents. It is offered through the Messages API, and only on select models, such as Claude Opus 5.5 and Claude Sonnet 5.5. The florist's developer therefore adds one nameless entry to the `tools` array of a Messages API request and runs the browser in her own application:

```json
{"type": "browser_toolset_20260801"}
```

She also needs to confirm that her model is supported on her platform. An unsupported `model` makes the API return an `invalid_request_error` before Claude runs.